**Why the traditional software lifecycle stalls under agentic coding**

"The AI-native SDLC playbook" is an Anthropic guide by Louis Claxton, dated August 21, 2026, that covers Claude Enterprise, Claude Code and Claude Tag. Its recommendations are best practices from Anthropic's Applied AI team, inspired by work with customers, for integrating Claude across every stage of the software development lifecycle (SDLC).

The SDLC, in the guide's definition, is the process that takes software from idea to production. Most organizations run some version of six stages: planning, design, building, testing, deploying and maintaining. Each stage has traditionally been a discrete phase with its own owner. Product managers write requirements, technical architects turn them into designs, engineers build, QA teams at regulated enterprises verify, release teams ship, and operations monitors what is running. Documents, tickets and sign-offs carry work from one phase to the next.

Claxton's central claim is that code is no longer the bottleneck. The traditional process was designed to be efficient when writing and implementing code cost more time and money than any other stage. PRDs, estimation rituals and product security reviews existed to force alignment during development work that could last weeks, months or quarters. The controls also assume that a human performs every step.

Once the build phase outruns that process, the playbook says, three things follow. First, the bottleneck shifts to the steps on either side of build, mainly plan, review/test and deploy, which continue at human speed. Second, controls stop matching reality: reviewing each line by hand made sense for human-written code but cannot keep up once agents write most of the diff. Third, governance costs go up, because exceptions still route through meetings and committees that convene weekly or monthly.